Telling an unfinished item from a finished one in `TASKS.md` comes down to markdown marks. Unfinished work is written as `- [ ] **Task title** - context, for whom, due date`, and further details go in sub-bullets underneath. Finished work is written as `- [x] ~~Task~~ (date)`, with a checked box and strikethrough. Both formats are specified by the task-management skill of the productivity plugin, found in Anthropic's anthropics/knowledge-work-plugins repository.